**Skill work that spans more than one API call**

Not every Agent Skill task fits inside a single Claude Messages API call. When the API pauses long-running Skill work, the application has two things to return in its next request: the response exactly as it arrived, and the ID of the container in which the Skill was running. Leaving out the ID costs the files produced so far in the turn, because a new container handles the request. The marker that identifies this situation is the response's stop reason, which reads `pause_turn`.